# Claude Motion: Animations Written as Code

Claude Motion is a capability of Anthropic's Claude product that turns a user's own material into animation. It works with four kinds of content: charts, text, shapes, and images. In the Claude changelog, Anthropic's running list of product updates, Claude Motion is filed under the Artifacts feature of Claude.

## How the animation is made

Claude writes each Claude Motion animation as code. This method determines what a user can do with the result afterward. Because the animation exists as code, its parts remain editable, and a user can change any word, any number, or any timing in it. The three editable elements correspond to what an animation says in its text, the figures that it displays, and when things happen as it plays.

## Release status

Claude Motion was first offered as a beta. A Claude changelog entry titled "Claude Motion is now generally available" announced that it had left beta and reached general availability on two account types, the Team plan and the Enterprise plan. Anthropic summarized the release in one line: "animate your charts, text, shapes, and images, then change any word, number, or timing." The entry directs people who want to begin using Claude Motion to the Help Center.